# Code review: summarizing project attachments from the Compliance API

This Python code processes parsed JSON from the Compliance API's project endpoints, which Claude Enterprise organizations use to read claude.ai projects. `project` is a project object, and `page` is a List project attachments response.

```python
def summarize(project_id, project, page):
    is_new = project_id.startswith("chan_")
    total = 0
    for a in page["data"]:
        total += a["size_bytes"]
        is_upload = a["id"].startswith("claude_file_")
```

**Comment 1: project kind.** IDs in the new projects experience, where Claude coordinates work in one ongoing conversation, do start with `chan_` instead of `claude_proj_`. Project IDs are meant to be opaque, however. Read `is_coordinated`, which is `true` for the new experience and `false` for a classic project. The prefix isn't needed for routing either: any chat, file or project endpoint that reads a project by ID accepts both forms.

**Comment 2: `size_bytes`.** In Anthropic's example response, `id`, `created_at`, `filename`, `mime_type` and `type` appear on both attachment types, but `size_bytes` and `md5` appear only on the `project_file` entry. Indexing `size_bytes` on that example's `project_doc` entry raises `KeyError`.

**Comment 3: upload detection.** A `project_file` is an upload such as a PDF, image or spreadsheet, fetched through Download file content. Its ID starts with `claude_file_`, or with `claude_proj_file_` in the new projects experience, so this check misses the second form. Test `type` instead.

**Comment 4: paging.** The response holds `has_more` and `next_page` beside `data`. Return them so the caller can continue.

```python
def summarize(project, page):
    is_new = project["is_coordinated"]
    uploads = [a for a in page["data"] if a["type"] == "project_file"]
    total = sum(a.get("size_bytes", 0) for a in uploads)
    return is_new, total, page["has_more"], page["next_page"]
```